Calling `list` on `$client->beta->sessions->resources` with a session ID reports what is attached to that Managed Agents session. In the Claude PHP SDK, where the method is beta, the entries sit in the result's `->data` array and each one has a `type`. One type needs special handling: a `memory_store` entry has no `id`. A loop that prints `$entry->id` should therefore check the type first and skip those entries.

```php
$listed = $client->beta->sessions->resources->list($session->id);
foreach ($listed->data as $entry) {
    if ($entry->type === 'memory_store') continue; // has no id
    echo "{$entry->id} {$entry->type}\n";
}
```